A teacher's assistant app shows the result of every shell command that its agent runs as plain text. The developer can't tell cut-short commands from finished ones, image data is printed as text, and long jobs look done when they aren't.

The built-in `Bash` tool in the Claude Agent SDK for Python reports all three conditions alongside `stdout` and `stderr`. The `interrupted` boolean says whether the command was interrupted. The optional `isImage` says whether `stdout` contains image data. The optional `backgroundTaskId` is the ID of the background task if the command is running in the background. She can check these keys in `UserMessage.tool_use_result` before choosing what to display.

```python
if result["interrupted"]:
    print("Command was interrupted")
elif result.get("backgroundTaskId"):
    print("Running in background:", result["backgroundTaskId"])
elif result.get("isImage"):
    print("Output is image data")
else:
    print(result["stdout"])
```